**If I contribute to Anthropic's Claude for Financial Advisors project, am I stuck maintaining my code afterwards?**

No. Section 6 (Support and Warranties) of the project's Individual Contributor License Agreement v2.2 says you are not expected to provide support for your Contributions, except to the extent you want to. A Contribution is original work you intentionally submit to Anthropic, PBC for inclusion in, or documentation of, its products. The agreement spells out three options: "You may provide support for free, for a fee, or not at all." Charging for help is therefore permitted, and so is declining to give any. Keep in mind that the repository's README describes Claude for Financial Advisors as a reference implementation that is not actively maintained and is not accepting contributions.